Two contact tools, `contact_search` and `contact_enrich`, and a `web_search` tool are the three exceptions in a tool list otherwise made of 12 names prefixed `company_` (for example `company_firmographic` and `company_contracts`). This list belongs to a business-to-business data plugin that appears in the Claude marketplace on claude.com under the name Phoenix by HG Insights.